`CLAUDE_RUNNER_SPAWN_REASON` is an environment variable in Claude Code self-hosted environments, which run cloud sessions on your own infrastructure and are in public beta on Team and Enterprise plans. The orchestrator passes it to the `spawn-runner` hook, the executable that starts an on-demand runner, and it carries the reason for each spawn request. A hook can log it next to `CLAUDE_RUNNER_SESSION_UUID` to record why it ran for a given session. The orchestrator needs Claude Code v2.1.318 or later.

```bash
printf 'session=%s reason=%s\n' "$CLAUDE_RUNNER_SESSION_UUID" "${CLAUDE_RUNNER_SPAWN_REASON:-}" >&2
```